A change to the Model Context Protocol (MCP) specification that targets a later release waits in its proposal branch or pull request until publication of the release currently being prepared. Development does not have to pause in the meantime, because drafting, prototyping, community feedback and internal review carry on at every point of the cycle. SEP-3398 (Release Cycle Updates, accepted 2026-10-14) sets this arrangement for MCP Working Groups.